**Design note: from a local Git server to GitHub in an observability agent**

*Context.* An agent built with the Python package `claude_agent_sdk` reaches external systems through Model Context Protocol (MCP) servers, MCP being an open-source standard for AI-tool integrations. The Claude Cookbook's Observability Agent notebook (September 12, 2025), which calls the package the Claude Code SDK, demonstrates this in two stages.

*Stage 1: local Git.* The Git MCP server supplies 13 Git-specific tools for examining commit history, checking file changes, creating branches and making commits. It requires a valid Git repository path, so `git_repo_root` below holds the output of `git rev-parse --show-toplevel`.

```python
git_mcp = {
    "git": {
        "command": "uv",
        "args": ["run", "python", "-m", "mcp_server_git", "--repository", git_repo_root],
    }
}
```

*Stage 2: the GitHub platform.* The GitHub MCP server widens the scope from local operations to full GitHub integration, with over 100 GitHub-specific tools. The notebook runs it in Docker and supplies a token from the `GITHUB_TOKEN` environment variable.

```python
import os

github_mcp = {
    "github": {
        "command": "docker",
        "args": [
            "run",
            "-i",
            "--rm",
            "-e",
            "GITHUB_PERSONAL_ACCESS_TOKEN",
            "ghcr.io/github/github-mcp-server",
        ],
        "env": {"GITHUB_PERSONAL_ACCESS_TOKEN": os.environ.get("GITHUB_TOKEN")},
    }
}
```

This dictionary is passed to `ClaudeAgentOptions` as `mcp_servers=github_mcp`.

*Why the second stage matters.* With GitHub's tools, a local assistant becomes able to monitor workflows, analyze CI/CD failures and provide actionable insights for production systems. The notebook describes the outcome as an autonomous observability system that watches GitHub Actions workflows, tells real failures apart from security restrictions and analyzes test failures in detail. It frames the change for a DevOps team as a move from passive monitoring to intelligent incident response.